`stderr` is an option of `query()` in the TypeScript Agent SDK (`@anthropic-ai/claude-agent-sdk`) that registers a callback for stderr output. The callback has the type `(data: string) => void`, so it receives the output as a string and returns nothing. No callback is set by default, as the option starts out `undefined`.

```typescript
import { query } from "@anthropic-ai/claude-agent-sdk";

const result = query({
  prompt: "Analyze this code",
  options: {
    stderr: (data) => console.error(data),
  },
});
```